To validate Bash tool calls with a script once a particular Claude Code skill has been invoked, put the hook in the skill's own YAML frontmatter. Under `hooks`, name the event, give it a matcher, and list a command handler:

```yaml
---
name: secure-operations
description: Perform operations with security checks
hooks:
  PreToolUse:
    - matcher: "Bash"
      hooks:
        - type: command
          command: '"${CLAUDE_PROJECT_DIR}"/scripts/security-check.sh'
---
```

A subagent's frontmatter accepts the identical structure. Here the matcher `"Bash"` picks the tool, and the event that places `security-check.sh` ahead of the call is `PreToolUse`.